Putting a member into a role-based access control (RBAC) group is a POST to `/v1/organizations/rbac_groups/{rbac_group_id}/members`, which yields one `*anthropic.RBACGroupMember`. The Anthropic Go SDK calls this method `client.Organization.RBACGroups.Members.Add`. Seeing who belongs to the group is a GET on the identical path, which yields a `*pagination.PageCursor[anthropic.RBACGroupMember]` through `client.Organization.RBACGroups.Members.List`. For both calls, the string argument after the context is the RBAC group ID.

```go
// client is the SDK client, ctx is a context.Context, groupID is a string
var body anthropic.OrganizationRBACGroupMemberAddParams
member, err := client.Organization.RBACGroups.Members.Add(ctx, groupID, body)

var query anthropic.OrganizationRBACGroupMemberListParams
page, err := client.Organization.RBACGroups.Members.List(ctx, groupID, query)
```